Someone maintaining the on-call calendar for a code-review bot sees a reminder from Anthropic with an answer-by date. He considers using it to reset the investigation's deadline, and he isn't sure where the reply goes.

The reminder is a Safety Notice from Enterprise Frontier Safeguards (beta) on Claude Platform. Its `respond_by` field says when Anthropic asks for an answer, and it can be `null`. It does not extend the 7 calendar days allowed for responding to a Safety Case, the request to investigate a set of messages. Those days count from the Safety Case's `created_at`, so the calendar should keep that deadline.

How to reply depends on `kind.type`. For `response_requested`, the team writes its response file, which on Amazon S3 goes at `review-responses/<case_id>.json`. For `question`, it contacts its Anthropic account team.